To decide when Claude has stopped writing, a grant-application editor runs a timer and treats three quiet seconds as the end. The "Save draft" button then unlocks, even when the reply actually failed halfway.

Async streams in the Anthropic Java SDK report their own ending, in either of two ways. The first is an `AsyncStreamResponse.Handler` that overrides `onComplete(Optional<Throwable> error)` and checks `error.isPresent()`. The second suits code that already works with futures: call `onCompleteFuture()` after `subscribe()`, then check `error != null` inside `whenComplete`.

```java
client.async().messages().createStreaming(params)
    .subscribe(chunk -> {
        IO.println(chunk);
    })
    .onCompleteFuture()
    .whenComplete((unused, error) -> {
        if (error != null) {
            IO.println("Draft failed");
            throw new RuntimeException(error);
        } else {
            IO.println("Draft finished");
        }
    });
```

`client` is an `AnthropicClient` and `params` a `MessageCreateParams`. The tests differ because the handler wraps the failure in an `Optional`, whereas `whenComplete` passes it directly and uses `null` for success.